# How to mark up a student item for the k12-check-for-understanding skill

These steps follow the student-facing template of `k12-check-for-understanding`, a skill in Anthropic's `anthropics/k12-teacher-skills` repository that produces short math checks as a student handout and a separate teacher guide.

1. **Start the body** with the topic as a heading and a line for the student's name and the date.
2. **Open one `<div class="item">` per item.** It holds the item number, the prompt, the figure and the choices. Nothing else belongs in it.
3. **Write the prompt once.** The skill tells Claude to keep it identical to the prompt in the teacher file, which repeats the item-number, prompt, figure and choices markup verbatim. If the answer depends on a property that only the figure shows, the prompt names that property.
4. **Give the figure a text equivalent.** The inline `<svg>` takes `role="img"` and an `aria-labelledby` attribute pointing at its title and description. The title says what is shown in the terms the item is read in, and the description supplies enough detail to work the item from text alone.
5. **Add the answer area.** Use a `<ul class="choices">` list lettered A to D, or a few `<div class="response-line"></div>` elements instead when the student writes a constructed response.

```html
<div class="item">
  <div class="item-number">Item 1</div>
  <div class="item-prompt">
    [Prompt text]
  </div>
  <svg viewBox="0 0 420 110" role="img" aria-labelledby="i1-t i1-d"
       xmlns="http://www.w3.org/2000/svg">
    <title id="i1-t">[what the figure shows, in the terms the item is read in]</title>
    <desc id="i1-d">[enough detail to work the item from this text alone]</desc>
  </svg>
  <ul class="choices">
    <li><strong>A.</strong> [Choice A]</li>
    <li><strong>B.</strong> [Choice B]</li>
    <!-- C, D likewise -->
  </ul>
</div>
```